At a craft brewery, one helper function builds every file attachment for Claude, and it always wraps the ID in a `source` object. That suits recipe PDFs and label artwork, but it produces the wrong shape for the fermentation dataset that Claude should analyze with code.

In the Claude Messages API, files uploaded through the Files API are referenced in two shapes. The `document` and `image` blocks nest the reference inside `source`:

```json
{
  "type": "document",
  "source": { "type": "file", "file_id": "file_011CNha8iCJcU1wXNR6q4V8w" }
}
```

The `container_upload` block, which sends a file to the code execution tool, has no `source` object. Its `file_id` sits at the top level next to `type`:

```json
{ "type": "container_upload", "file_id": "file_011CNha8iCJcU1wXNR6q4V8w" }
```

The helper therefore needs a separate branch for datasets that emits the flat form.